**Skills and Skill Versions Compared in the Claude API's Beta Skills API**

The beta Skills API of the Claude API addresses a whole skill and a single version of a skill through separate paths. The two levels use the same HTTP methods for the same jobs, and the difference lies in how many identifiers the path carries.

At the skill level there are four endpoints in total. Create Skill is POST `/v1/skills` and List Skills is GET `/v1/skills`, and neither needs an identifier. The other two, Get Skill and Delete Skill, point at one skill through the `{skill_id}` placeholder, which stands for that skill's identifier.

Pointing at one version takes two identifiers: `{skill_id}` for the parent skill and `{version}` for the version itself.

| Job | One skill | One version of a skill |
|---|---|---|
| Retrieve | GET `/v1/skills/{skill_id}` | GET `/v1/skills/{skill_id}/versions/{version}` |
| Delete | DELETE `/v1/skills/{skill_id}` | DELETE `/v1/skills/{skill_id}/versions/{version}` |
| Endpoint names | Get Skill, Delete Skill | Get Skill Version, Delete Skill Version |
| Identifiers in the path | one | two |

Within each column, retrieval and removal share a path. A GET on `/v1/skills/{skill_id}` fetches the skill, and a DELETE on the identical path removes it. Likewise, `/v1/skills/{skill_id}/versions/{version}` returns a specific version when called with GET and deletes that version when called with DELETE.

Reading across a row, the version path is the skill path with `/versions/{version}` appended. That suffix decides whether a request targets the skill or one of its versions.